Running a test prior authorization (PA) request is the recommended way to check that a custom letter template is formatted correctly. A related recommendation concerns placeholders: each should be typed with its exact spelling and brackets, so the member's name is written `[MEMBER_NAME]`. Both pieces of advice appear among the tips in the notification letter template guide for the Prior Authorization Review skill, a Claude Code skill in anthropics/healthcare.